**Where's the session resource in the Anthropic Terraform provider? I've searched and can't find how to declare one.**

Terraform doesn't create Claude Managed Agents sessions. A session gets started by your application, or by a deployment (`anthropic_beta_deployment`) running on its schedule. The configuration's job is to define resources such as the agent and the environment, then output the IDs a session needs.

With an agent resource named `assistant` and an environment resource named `dev`, add:

```hcl
output "agent_id" { value = anthropic_beta_agent.assistant.id }
output "environment_id" { value = anthropic_beta_environment.dev.id }
```

After the apply, pass those two values to the application, which uses them when it starts a session. The `anthropics/anthropic` provider is in beta, so expect breaking changes.